Sabaki ("handling") is the triage agent in the Nakama, Shahboz Ibragimov's fleet on Claude Managed Agents. It works on the leads assigned to Ibragimov, a business development representative on Anthropic's Japan team. By his October 2026 description, it qualifies each lead, categorizes it against pre-set criteria and takes the defined next step for that category, such as drafting a reply that points to self-serve or crafting a customized first email. Sabaki also updates the lead record in Salesforce and drafts the first-touch email from the fleet's shared knowledge base.